A freelance consultant receives three Zoom requests from clients in one week and must decide how to build each. The first is a nightly job, the second an assistant feature, and the third a blend. The "APIs vs MCP Routing" guide in the partner-built Zoom plugin, in Anthropic's knowledge-work-plugins repository, offers an example request for each route to compare against.

"Create meetings nightly and sync metrics to BI" goes to the `zoom-rest-api` skill, since scheduled jobs and reporting are deterministic work. "Let my assistant search meeting content and fetch transcripts" goes to the `zoom-mcp` skill, the route where an AI agent chooses tools according to context. "Automate meeting lifecycle, then let agents answer questions from summaries" goes to `zoom-rest-api` plus `zoom-mcp`, because it combines backend automation with AI-driven interaction. The consultant can match each client's request to the nearest example and take that route.